A platform that provides Enterprise Frontier Safeguards to its end customers, or zero data retention on certain Claude models, has a step to complete before it can know its count of user profiles (the Claude Platform records that distinguish customers' requests). That count follows from how each product or service it offers is classified. The required first step is therefore to classify each offering.